A subtitle-checking service keeps a small function that picks older or newer schema rules from a model's version number. It stumbles on Claude Mythos Preview, whose name has no number, and the developer is unsure where Claude Fable 5.2 belongs.

The split concerns structured outputs, the Claude Platform feature that constrains output to a JSON schema. Its earlier-model rules cover Claude Mythos Preview and every model with a version number of 5.5 or lower, such as Claude Haiku 5.5 and Claude Fable 5.2. The function needs a special case for Claude Mythos Preview.

For these models, the general JSON Schema limitations still apply, with three differences:

- Most nonstandard keywords, such as OpenAPI's `nullable`, are accepted, though later models return an error.
- Output can differ from an `enum` or `const` value in capitalization.
- `"$ref": "#"` outside `$defs` and `definitions` is accepted but yields an empty or invalid value, with no error.